Rafael keeps the books for a nonprofit and compares periods in a spreadsheet he fills by hand. Each report covers its own period, so the change from one quarter to the next takes figures from separate files.

The Claude Cookbook recipe "Using Haiku as a sub-agent" (published March 13, 2024) demonstrates this kind of cross-document analysis in Python. Claude Haiku 5.5 sub-agents, model calls that extract information from PDFs, read Apple's four fiscal 2023 quarterly statements. In the sample run, Claude Opus 5.5 combined their extracts into a table of quarter-over-quarter and year-over-year changes. For Q2 FY23 it showed net sales of $94,836M, down 19.1% from Q1 and down 2.5% from a year earlier. It also noted that the four quarters add up exactly to the reported full-year total of $383,285M. Rafael can follow the same steps with his own PDFs and question.